Writing error handling for a client library, a freelance contractor needs to know which failures are defined for the Claude API calls that manage an organization's outside keys, and which HTTP status goes with each. The Claude API External Keys endpoints define four error codes:

| `error_code` | HTTP status |
|---|---|
| `external_key_in_workspace_policy` | 400 |
| `external_key_validation_failed` | 400 |
| `external_key_validation_timed_out` | 400 |
| `external_key_changed` | 409 |

Three of the four codes share status 400, so the status alone cannot tell them apart, and her handler should branch on `error_code`. The difference affects what happens next: after `external_key_validation_timed_out` the caller waits a moment and resends, and after `external_key_changed`, the only one with status 409, the caller sends the request again.